A technical SEO specialist at a travel publisher needs the same check run on a long list of web pages. She works with Botify through Claude and does not want the chat filled with page addresses and result rows.

The `botify-mcp` skill, part of the Botify plugin in the Claude marketplace, addresses this. It guides Claude to call Botify MCP tools correctly, Botify MCP being the link between AI assistants and Botify. It also guides Claude to fan a tool out with `batch_run`, applying it across many items so that lists of URLs or rows never enter the conversation.

Botify's listing says to use the skill whenever the user is on the Botify MCP or asks to run a tool on many URLs. Her request meets both conditions, so with the plugin added she asks Claude to run the tool across her URLs.